**Waiting for a rejection notice that never comes**

*Q: Two days since we answered a Safety Case, and nothing has told us the file was rejected. I take that as good news, and the `open` status is just lag?*

Silence isn't acceptance here. In Enterprise Frontier Safeguards (beta), Anthropic doesn't tell you when a response file is invalid. The signal to watch is `status.type` in the Safety Case file under `review-cases/` in your Case bucket. Anthropic's scheduled check of `review-responses/` accounts for about a day, and you're past that. Compare your file with the validity rules, such as the correct path, the required fields (`schema_version`, `case_id`, `submitted_at`, `determination`), and no fields outside the format. Then replace it. You can replace the file until Anthropic reads a valid response, and the first valid one that it reads is final.